A developer at a logistics company must have an agent build a weekly shipping-delay spreadsheet. She has a paragraph describing the task and no acceptance checklist, so she plans to send a plain prompt and skip automated grading.

A missing checklist is no reason to skip it. In Claude Managed Agents (beta), an outcome runs an iterate, grade, revise loop against a rubric, and a starter rubric can be drafted from the task description itself: 5-10 concrete criteria covering the artifact's format, required content, and quality floor, tuned afterward. In the Python SDK:

```python
# Starter rubric: tune these criteria
RUBRIC_MD = """
- Output is an .xlsx file
- One row per delayed shipment
- Has a numeric `days_late` column
- Has a summary of delays by carrier
- No row has an empty shipment ID
"""

client.beta.sessions.events.send(
    session_id=session.id,
    events=[{
        "type": "user.define_outcome",
        "description": "Build the weekly shipping-delay spreadsheet in .xlsx",
        "rubric": {"type": "text", "content": RUBRIC_MD},
    }],
)
```